An outage, a holiday or a launch can affect how comparable one set of product numbers is with another, so a metrics review notes such events. It also flags data quality problems already known and lists metrics the team ought to track but does not yet. In metrics-review, a skill from the Product Management plugin in Anthropic's anthropics/knowledge-work-plugins repository, these notes appear under Context and Caveats.